**Finding payment method, prepaid upgrade and cost report events**

An update to an organization's default payment method is logged in Anthropic's Compliance API activity feed as `payment_method_updated`, whereas the removal of a saved payment method is logged as `payment_method_removed`. Upgrading the organization's API billing to the prepaid plan has the type `platform_billing_upgraded_to_prepaid`. Viewing the cost report is an activity too, named `platform_cost_report_viewed`. To list removed payment methods, filter on the matching type:

```
GET /v1/compliance/activities?activity_types[]=payment_method_removed
```